**Same call ID, seen again: don't run the tool**

A client that executes every ID in every idle event can run one custom tool call more than once. Nothing is gained by the repeat, because Claude Managed Agents (beta) accepts a second `user.custom_tool_result` for the same call and gives it no effect. Run each call once only. The repetition happens in sessions with async tools, where multiple `session.status_idle` events can list a call that is waiting for your answer.